Every month a data analyst at a hotel chain emails department heads to ask how many of their people use Claude, then types the guesses into a spreadsheet. What he needs is a group-by-group view of Claude Enterprise adoption, and there are two ways to get it. He can use the Analytics API by group. Or he can take the spend CSV and join it to his group mapping, the record of which members belong to which group. The breakdown matters because an organization-wide total can mislead: a high count can be one enthusiastic team. With the group view he can read active members by group and see whether adoption is spread across housekeeping, front desk and finance or concentrated in one of them.